A chart limit in a metrics prompt for Claude Cowork caps how many visuals Claude produces. The phrase "two charts that prove it" is an example. It holds the output to the before/after chart and the segment split, the two views that carry the narrative's argument about what moved and why, and it prevents a dashboard dump.